The Claude API's preserved-thinking check runs on the request as the client sent it. The check verifies that the conversation before a replayed thinking block is unchanged, so changes made by the API afterward fall outside it. Server-side compaction, context editing, thinking clearing and text that the API injects itself are all examples of server-side additions or rewrites that do not fail the check.